To get a fixed thinking budget back on a model that still allows one, change the `thinking` argument of the Claude API call. This works on Claude Sonnet 4.6 and Claude Opus 4.6 but not on Claude 4.7 and later models. In Python:

```python
response = client.messages.create(
    model="claude-sonnet-4-6",
    max_tokens=16000,
    # was: thinking={"type": "adaptive"},
    thinking={"type": "enabled", "budget_tokens": 10000},
    messages=[{"role": "user", "content": prompt}],
)
```

Switch only between turns, and count on one prompt cache miss for the request that follows. The type `"enabled"` with `budget_tokens` is extended thinking, which is deprecated on the two 4.6 models, and this swap is the rollback from adaptive thinking.